**The new-matter intake in privacy-legal asks for the client and the counterparty. Will it warn me about a conflict of interest?**

No. The matter-workspace skill in the privacy-legal plugin, part of Anthropic's claude-for-legal repository, does not run a conflicts check. When you create a matter with `/privacy-legal:matter-workspace new <slug>`, the intake interview asks for details such as the client, the counterparty and related matters, but it only captures what the user declares. The skill lists a conflicts check among the things it does not do, and says that conflicts are the practitioner's or firm's job. Closed matters are archived and remain readable for conflicts purposes, but the checking itself is left to people.